When an infrastructure team wants its cost-anomaly report built on the data that Finance looks at, Claude needs to read the cost-and-usage tables in the warehouse. In Claude Cowork, the way to allow those queries is to add the Snowflake connector while setting up the cloud cost anomaly workflow. The user controls the permissions and access.